**Q: I follow European football and cricket, so I assumed Claude's sports scores were useless to me. Is it all US leagues?**

Coverage goes well beyond the US. For international soccer, Claude can look up data for the English Premier League, La Liga, Serie A, Bundesliga, Ligue 1 and the Champions League. Cricket is supported too, along with tennis, golf, NASCAR and MMA.

Depending on your question, Claude can give recent results, live scores, upcoming games, standings, rankings and detailed game stats. Note one gap: detailed game stats, such as box scores and player stats, are not available for golf or NASCAR. All sports data appears as text rather than as a visual widget.